**Q: Do the published dashboards in Claude for Manufacturing follow their own layout rules, or the same ones as the plugin's other pages?**

A: The same ones, since a published dashboard is still a page the plugin produced. It uses the house style from `artifact-style.md`, with no new palette. The freshness banner comes first and is never a footnote; only a safety-flagged record or a blocked safety status may sit above it. Per `computed-figures.md`, every number on the page, including each trend point and each header count, is printed from a computation listed in the figures block. Every count also has an example row.